**Q: With per-message effort on the Claude API, what picks the turns that get more effort?**

That decision needs a mechanism you supply. Per-message effort changes how many tokens Claude spends from one user turn to the next while keeping the cached prefix, but something has to label a turn as routine or hard.

There are two options. Where your application already knows the task type of a turn, use that to choose the level. Otherwise, put a classifier in front. A classifier isn't free in latency terms: its own wait adds to the time the user experiences, and its mistakes count too, such as sending a hard turn through at low effort. Include both when you evaluate the design.